**Q:** Small thing, but it's been on my list. I'd like people to see their own camera flipped, like a selfie preview. Does the Zoom Video SDK for Web have something for that, and can I find out whether it's currently flipped?

**A:** It has a method for each. Calling `await stream.mirrorVideo(true)` mirrors the user's own video, which the video-rendering guide in the partner-built Zoom plugin for Claude calls selfie mode. To read the current mirror state, call `stream.isVideoMirrored()`. Both are methods of the media stream, which the app gets from `client.getMediaStream()` after joining the session.

```javascript
// Mirror your own video (selfie mode)
await stream.mirrorVideo(true);

// Check current mirror state
const isMirrored = stream.isVideoMirrored();
```